**`mail.host` and `mail.port`: the settings behind mail connection errors**

`mail.host` and `mail.port` name the mail server that a self-hosted Claude Managed Agents server connects to, and your server has to be able to reach that host and port directly. Check both values, along with that direct access, whenever a message in the server log or from `check-mail` contains one of these:

- `i/o timeout`
- `connection refused`
- `lookup`

Restart the server after you've corrected the cause.